Priya has just installed Claude Code in her terminal and has a short wish list. She wants a different theme, she wants her test command to run without a permission question, and she wants to try another model for one afternoon.

Claude Code offers three ways to change a setting, and each wish fits one of them. The theme is a personal option, so she runs `/config` and picks it from the menu's **Config** tab. The test command needs a permission rule, so she edits a settings file such as `~/.claude/settings.json` and adds an entry under `permissions`. The model trial shouldn't be saved, so she sets it for one session from the command line, for example with the `--model` flag when she starts `claude`. The `/config` menu lists only a short set of options, so other keys need a file edit or a startup value.